The `(active)` marker in `ant auth status` output identifies the winners: the credential source and the workspace that the Claude Platform `ant` CLI settled on. Because the command is a status report and not a health check, its exit status is not something to script against. In this sample, a profile signed in through OAuth and the Engineering workspace are the ones in use:

```text
Credentials
  (active) * Profile (user_oauth) [via active_config]       sk-ant-oat01-EXA...
...

Workspace
  (active) * Workspace                                      wrkspc_01... (Engineering)
```